Drivers at a car rental company upload full-resolution phone photos at return, and a developer forwards them unchanged to the Claude API to check for dents. Image input now dominates the token count.

Because the Claude API tokenizes images by pixel area, photos should be pre-downscaled to the minimum resolution the task needs. 1280×720 is a safe default that caps each image at about 1,200 tokens. In Python with Pillow:

```python
from PIL import Image

photo = Image.open("damage_photo.jpg")
thumb = photo.copy()
thumb.thumbnail((1280, 720))
```

In the Claude Cookbook's cost optimization guide (August 9, 2026), which used Opus as its default model, a raw claim photo cost about 4,000 tokens. After a 4x downsample the count was 928, and the model could still answer whether the bumper was dented.